**Three scopes, one event**

Grace, a platform engineer, has three wishes for her team's agent: inspect file changes, record calls to tools connected through the open standard MCP, and keep a general log. She assumed each needed a separate mechanism.

In the Claude Agent SDK, hooks (callbacks run on agent events) can be listed under one event with matchers of different scopes. A matcher is the pattern tested against the tool name. Under `PreToolUse`, which fires before a tool call, she combines an exact list, a regex and an entry with no matcher. In Python:

```python
options = ClaudeAgentOptions(
    hooks={
        "PreToolUse": [
            HookMatcher(matcher="Write|Edit|NotebookEdit", hooks=[file_security_hook]),
            HookMatcher(matcher="^mcp__", hooks=[mcp_audit_hook]),
            HookMatcher(hooks=[global_logger]),
        ]
    }
)
```

In TypeScript:

```typescript
const options = {
  hooks: {
    PreToolUse: [
      { matcher: "Write|Edit|NotebookEdit", hooks: [fileSecurityHook] },
      { matcher: "^mcp__", hooks: [mcpAuditHook] },
      { hooks: [globalLogger] }
    ]
  }
};
```

The first entry covers Write, Edit and NotebookEdit, the second covers MCP tools whose names start with `mcp__`, and the third doesn't filter by tool name. Grace defines each named callback, and matching hooks run in parallel.